A partner at a small litigation firm asks his associate, Tom, whether a skill written by a stranger can be trusted just because a tool listed it. Tom found the skill through the Legal Builder Hub plugin, part of Anthropic's `claude-for-legal` repository, and needs an accurate answer.

Being listed does not settle the question. The hub puts every community skill through three steps: it shows the skill raw before install, scans it for prompt-injection patterns such as override or authority claims, and evaluates it against the Legal Skill Design Framework. These steps give Tom material for a judgment, but they do not make the judgment for him. The README states the division of labor: "The plugin helps you find and evaluate; you decide what to trust." Tom therefore reads the raw text, weighs the scan and the evaluation, and makes the call himself.